**Q: Our team writes C# desktop apps, and I assumed the Zoom Video SDK for Windows was strictly for C++ developers. Are we shut out?**

No. The video-sdk/windows skill, part of the partner-built Zoom plugin in Anthropic's knowledge-work-plugins repository, says developers can build custom video applications on the Zoom Video SDK for Windows "with C++ or C#/.NET integration." Your assumption is understandable, because the skill's one-line description calls it a C++ integration. For C# work, the skill describes reaching the SDK through a C++/CLI wrapper, a layer that exposes a native C++ library to .NET code. It gives that wrapper approach for both WinForms and WPF applications, while native C++ Win32 applications use the SDK directly.